A model switch by itself never fails the prefix check of preserved thinking on the Claude API, which tests that the conversation before a replayed thinking block is unchanged. The switch can still bring a real edit with it: a system prompt or tool list that is re-rendered and persists past the switch. Examples are a fallback banner and a prompt keyed to the last responder. Breaks triggered by a switch are reported as `system_rerendered`, `tool_set_changed`, `tool_schema_changed` or `predecessor_missing`.